Claude supplies the arguments of a tool call as JSON, while a Java application works with typed objects. With the beta message types of the Anthropic Java SDK, the application reads `toolUseBlock.name()` to learn which tool was requested, such as `"get_weather"`, and rejects unrecognized names with an exception. It then converts the JSON into the tool class and runs it after a null check. The conversion step is `BetaToolUseBlock.input(Class<T>)`, used here with tool class `GetWeather` and result class `Weather`.

```java
static Object run(BetaToolUseBlock toolUseBlock) {
    if ("get_weather".equals(toolUseBlock.name())) {
        GetWeather tool = toolUseBlock.input(GetWeather.class);
        return tool == null ? new Weather("unknown") : tool.execute();
    }
    throw new IllegalArgumentException("Unknown tool: " + toolUseBlock.name());
}
```